**One email address, multiple Claude accounts**

A single email address can be associated with multiple Claude accounts, and a user in that position may want to remove only some of them. A person with two accounts under one address, for example, might wish to delete one and keep the other. Anthropic therefore needs the user to state which accounts are meant when submitting the deletion request for consumer Claude accounts such as Free, Pro or Max.